**Where do I download the macOS installer package for Claude Desktop, and which version will I get? I'm new to managing our third-party deployment.**

Use this link for the `.pkg`:

```
https://claude.ai/api/desktop/darwin/universal/pkg/latest/redirect
```

It serves the newest Claude Desktop version whose rollout has completed. Don't assume that this matches or beats what your Macs are running; check the served version against the installed app first. That comparison matters when you install over an existing copy, because macOS leaves a newer app unchanged while reporting success. For a third-party (3P) deployment that needs prompt-free updates for standard users, the served version must also be 7.37095.0 or later.